Montgomery County Food Bank, a nonprofit that supplies food across Montgomery County, Texas, reported a large reduction in reporting time in its Claude customer case study. A monthly reporting spreadsheet that had required a week of work was cut to 30 seconds. The food bank used Claude Fable and Claude in Excel for the task, which Data Analytics Manager Stephanie Arend had previously put together.